Specialized AI agents can exceed what each could do alone without any central authority directing them. They act autonomously, exchange information in real time and align their actions, so that coordination arises out of their interactions. According to Anthropic's guide "Building Effective AI Agents", this emergent coordination is what chiefly separates such designs from hierarchical ones, and the guide calls them collaborative systems.